**Code review: an overloaded Claude Code skill**

A pull request adds a verification skill, meaning a Claude Code skill that checks finished changes. The folder as submitted has one file:

```
verify/
  SKILL.md    # name, description, procedure,
              # pages of testing background,
              # and a long shell script pasted inline
```

**Comment 1: the basics are present.** A skill is a folder containing SKILL.md, and SKILL.md needs a name, a description that triggers the skill, and the procedure. This submission has all three. The trouble is the extra material packed in around them.

**Comment 2: move the background out.** The pages of testing background should go in a `reference.md` placed next to SKILL.md, with a link to it from SKILL.md. Claude opens that file only when it needs the depth, and the main file stays short.

**Comment 3: make the script a real file.** Shell commands pasted into SKILL.md are text in the instructions. Saved as a script in the skill folder, they are executed by Claude rather than loaded into context. A `check.sh` that runs all the gates (the checks that a change has to clear) lets the skill carry its own tooling.

**Requested layout:**

```
verify/
  SKILL.md       # lean: name, description, procedure
  reference.md   # detailed material, linked from SKILL.md
  check.sh       # runs all the gates
```

**Summary for the author.** SKILL.md should be lean and say what to do. Long explanations and executable scripts belong in side files within the same folder. Changes requested.